**Q: A teammate marked our fix "verified" because the end-to-end test is green. What should I ask before I believe it?**

Ask where the check enters the pipeline. The `incident-investigate` checklist in Anthropic's claude-tag-oncall plugin warns that an end-to-end check proves only the path it actually enters. If the test injects its input downstream of the failing component, it has never exercised that component, however green it runs, so it may have bypassed the broken part entirely. The checklist's advice is to verify a fix "through the same door the real traffic uses", meaning the same entry point that real requests take.